**`tool_addition` with an `mcp_toolset` definition (beta)**

A `tool_addition` block whose `definition` is an `mcp_toolset` makes an MCP connector server's tools available from its position in a Claude Messages API conversation. The block travels in a `role: "system"` message appended to `messages`, and the `tools` array needs no edit. The server's connection details are listed in `mcp_servers` as usual. The request sends the beta headers `inline-tools-2026-09-15` and one of `mcp-client-2026-09-15` or `mcp-client-2026-11-21`.

```json
{
  "role": "system",
  "content": [
    {
      "type": "tool_addition",
      "tool": {
        "type": "tool_definition",
        "definition": { "type": "mcp_toolset", "mcp_server_name": "calendar" }
      }
    }
  ]
}
```